**The `--marketplace` flag of `/plugin install`**

`--marketplace <source>` lets `/plugin install` add a marketplace and act on one of its plugins in a single command, inside an interactive Claude Code terminal session. It requires Claude Code v2.1.275 or later.

```text
/plugin install <plugin> --marketplace <source>
```

Claude Code first adds the marketplace found at `<source>` if you haven't added it yet. It then installs the plugin or opens the plugin's details. `<plugin>` is a plugin `name` or `name@marketplace`.